**Briefing: "Evals for taste: Hill-climbing a slide-generation agent" at Code w/ Claude 2026**

Code w/ Claude 2026 includes a session titled "Evals for taste: Hill-climbing a slide-generation agent". An eval is a test that measures how well a model or agent performs. Hill-climbing, in its usual sense, means improving a system step by step against a measure.

**What was built.** The session's description on claude.com reports an eval system with three properties:

- It was rubric-driven, meaning that evaluation followed a set of criteria.
- It was replayable, meaning that it could be run again.
- It was built from real user projects.

**What it measured.** According to the description, the system gave five kinds of signal: quality, cost, latency, error and token signals.

**How quickly it reported.** The description puts the turnaround at under 6 hours per model change. The figure is stated per change of model, and it covers the delivery of those five signals.

**What it became.** The description says that the system then "Evolved into dev flywheel powered by real user dissatisfaction signals." A development flywheel is a repeating cycle in which each round of work feeds the next. Real users therefore appear twice in the account: their projects were the material from which the eval system was built, and signals of their dissatisfaction powered the flywheel that it evolved into.